# Decision Guide: Whether and How to Add Optional Charts

In the initiating-coverage skill of Anthropic's equity-research plugin, published in the financial-services GitHub repository, Step 4B of Task 4 leaves one choice open: whether to go beyond the 25 required charts.

**Is the chart already required?** If so, it involves no decision. Market Share Breakdown (chart_17) and Competitive Benchmarking (chart_18) make up the required Competitive & Market group, and the Operating Metrics Dashboard (chart_13) is the required Scenario Analysis chart. All three belong to the 25 and do not count as additions.

**Does the report need more visual density?** Task 5 has a target of "1 chart per 200-300 words". Optional charts help reach it and supply further visual storytelling. Step 4B allows 1-10 of them, so a report that uses the step ends with 26-35 charts. Adding three, for example, gives 28.

**Which subject should the extra chart cover?** The optional list has ten entries, arranged here by topic:

| To show | Optional chart |
|---|---|
| Customers | chart_19 Customer Acquisition Trends |
| Unit economics | chart_20 Unit Economics Evolution |
| Product plans | chart_21 Product Roadmap Timeline |
| Geography | chart_22 Geographic Expansion Map |
| Research spending | chart_23 R&D Investment Trends |
| Selling efficiency | chart_24 Sales & Marketing Efficiency |
| Working capital | chart_25 Working Capital Trends |
| Debt | chart_26 Debt Maturity Schedule |
| Ownership | chart_27 Ownership Structure |
| Analyst targets | chart_35 Analyst Price Target Distribution |

Choosing every row brings the total to 35, the top of the range, and skipping Step 4B leaves it at 25.